**Q: I timed my Claude API calls last Tuesday. Today I made a change and it's faster than that number. Valid comparison?**

No. Claude API latency varies with traffic load and time of day, so the gap between Tuesday's figure and today's may have nothing to do with your change.

The claude-api skill's `/claude-api latency-optimize` workflow requires the comparison to happen within one run. Time the current setup beside the changed one, use the same tasks for both, and send both from the same client. An earlier number is never the baseline, however carefully it was recorded. For your case, rerun the unchanged setup now alongside the new one, and use the difference between those two timings as your result.